**Offering an opt-in connector in Claude Desktop**

An administrator of a third-party Claude Desktop deployment can make a remote MCP connector available without placing it in anyone's sessions. Each person then opts in by opening the + menu and switching it on under Connectors. The setting for this is `defaultState` with the value `off` on the remote `managedMcpServers` entry, introduced in v4.29.0 on 2026-10-27. Take care when applying it to a connector already in use, because anyone who has not switched that connector on will find it turned off.